A travel-itinerary company runs one product through Claude Platform on AWS and another through Claude Models on Google Cloud (Anthropic managed). Its platform team is drafting access requests for a reporting service and wonders whether an Admin API key covers both.

It covers neither. Both endpoints of the beta Usage and Cost Analytics API are available on each platform, but they use the cloud's own credentials.

| Platform | Base URL and credentials | Permissions |
| --- | --- | --- |
| Claude Platform on AWS | The Claude Platform on AWS base URL and its authentication | AWS IAM actions `ListAccountUsage` and `ListAccountCost` |
| Claude Models on Google Cloud (Anthropic managed) | The organization-level base URL with Google Cloud credentials | `usageAnalytics.list` for `/usage`, `costAnalytics.list` for `/cost` |

On AWS, each request also reports only the workspaces in the region of the endpoint called.